The example prompt in Claude Academy's "Understand and extend an inherited spreadsheet" use case begins by pointing Claude to the file's Legend tab and cell comments. It then asks how the four tabs connect, what the seasonality adjustment and CAC Payback formulas do, and whether anything important is undocumented. After those questions, it requests visual elements such as data bars on margins or a growth-from-baseline column, comments on complex formulas, and an extension through Q3 2026 that follows the patterns of Marcus, the original author.